New hires on a game studio's tools team often run a Claude Code shortcut against a settings file they haven't created yet. The team's mentor wants the shortcut to notice and to help them make one.

The plugin-dev plugin's command-development skill offers a file existence check pattern for slash commands:

```markdown
---
description: Process configuration
argument-hint: [config-file]
---

Check file exists: !`test -f $1 && echo "EXISTS" || echo "MISSING"`

If file exists:
Process configuration: @$1
Otherwise:
Explain where to place config file
Show expected format
Provide example configuration
```

The inline bash line, marked by `!` and backticks, runs `test -f` on the first argument and prints `EXISTS` or `MISSING`. When the file exists, the example command processes it through the file reference `@$1`. When it is missing, the command tells Claude to do three things: explain where to place the config file, show the expected format and provide an example configuration.